**Who decides when IT set no rule**

Kenji, a freight dispatcher, asks Claude to update a shipment record through his company's logistics server, and an approval prompt appears. His administrator never wrote a rule for that tool.

In Claude Desktop on 3P, Claude's calls to an MCP tool with no entry in the server's `toolPolicy` (the administrator's per-tool approval settings) stay under the user's control. Outside Auto mode and bypass permissions mode, Kenji is prompted and can:

* approve once;
* approve for the rest of the task, which is offered for tools that can modify data;
* grant a standing approval, unless the administrator set `mcpPersistentAlwaysAllowEnabled` to `false`.

Some tools behave differently. Built-in connectors apply default policies to some of their tools, and the built-in web search and some read-only tools run without a prompt in the Claude tab.